**Is `depth` the number of sessions currently running?**

*I graphed `depth` from the self-hosted Claude Managed Agents queue stats as "active sessions". It reads 0 while workers are clearly busy.*

The label is the problem. In the work queue stats for a self-hosted Managed Agents environment (beta), `depth` counts items that are waiting to be claimed. Once a worker claims an item, it's no longer waiting, so a busy fleet with nothing queued behind it shows 0.

Relabel the graph as backlog. The field has two intended uses: scaling your worker fleet and alerting when unclaimed work piles up. You get it from `GET /v1/environments/{environment_id}/work/stats`. In the C# and Go SDKs the field is spelled `Depth`; elsewhere it's `depth`.